Switching a conversation from `claude-fable-5-2` to `claude-opus-5` raises no error over the newer model's reasoning, yet the turns after the switch run without it. The API removes those blocks ahead of the model and charges nothing for them, because Claude Opus 5 is unable to read thinking blocks written by Claude Fable 5.2. Going the opposite way loses nothing: reasoning that Claude Opus 5 produced earlier in the conversation stays readable for Claude Fable 5.2.